**The start and the successful end of an LTI launch**

An LTI launch can show up at two points in Anthropic's Compliance API activity feed: when it begins and when it finishes successfully. The beginning is logged under the type `lti_launch_initiated`, and successful completion is logged under `lti_launch_success`. A request filtered on both types lists launch starts and successful launches together:

```
GET /v1/compliance/activities?activity_types[]=lti_launch_initiated&activity_types[]=lti_launch_success
```